No Helm release exists to uninstall at a marine equipment supplier, because its engineer deployed Claude's connection software from plain YAML files. After a breach, the running pods are gone, and the engineer is ready to erase the keys.

A step comes first. For a compromised MCP tunnel in Claude Enterprise that was installed with `kubectl apply` (Kustomize included), the engineer deletes the resources in that install's manifests from the cluster. This handles whatever from the install can still run, and it comes before the stored credentials are deleted.

The credential deletion then follows the Helm instructions, as `kubectl apply` installs do wherever they have none of their own. The engineer uses the install's own cluster context and name, and does this work only once an Owner has archived the tunnel.